**`caption-status` and `caption-enable` (Zoom Video SDK for Web)**

`caption-status` and `caption-enable` are two live-transcription status events in the Zoom Video SDK for Web. The first fires when the transcription status changes and carries a payload with `autoCaption` and `language`. The second hands its handler a single value, named `isEnabled` in the Zoom plugin's event-handling guide, that says whether captions are enabled or disabled.

```javascript
client.on('caption-status', (payload) => {
  const { autoCaption, language } = payload;
  console.log('Caption enabled:', autoCaption, 'Language:', language);
});

client.on('caption-enable', (isEnabled) => {
  console.log('Captions:', isEnabled ? 'enabled' : 'disabled');
});
```